# Design note: strict validation at an LLM gateway and Claude Code `400` errors

An LLM gateway that inspects request bodies can refuse content that the Anthropic API would accept. Two Claude Code rollouts showed this, and each produced a `400` on every request, phrased in the gateway's own words.

**Tool schema patterns, v2.1.265 through v2.1.267.** A gradual rollout gave the Artifact tool a schema whose regular expression used `\p{...}` Unicode character classes. Any gateway or upstream that ran each tool schema's `pattern` through its own regex engine rejected the whole request. Versions from v2.1.268 don't send the expression. Users who stay on an affected version can turn artifacts off, which takes the tool and its schema out of requests.

**Tool types, v2.1.275.** A gradual rollout added an advisor tool entry to requests even when the advisor was off. The entry was only a declaration and held no conversation content. Gateways or upstreams that validated tool types answered with errors like `Input tag 'advisor_20260301'`, while gateways that forwarded body fields unchanged were unaffected. From v2.1.276, Claude Code omits the entry behind an `ANTHROPIC_BASE_URL` gateway unless the advisor is on. On v2.1.275, `CLAUDE_CODE_DISABLE_ADVISOR_TOOL=1` removes it.

**Unrecognized fields.** A related failure comes from an upstream that rejects fields Claude Code sends to Anthropic-format endpoints, with messages naming `context_management` or reading `Extra inputs are not permitted`. Setting `CLAUDE_CODE_DISABLE_EXPERIMENTAL_BETAS=1` holds back most pre-release fields. Betas outside that flag need the matching `CLAUDE_CODE_USE_*` provider variable, which restricts requests to what the provider accepts.